**Searching the error text works in Ruby but not in Rust**

In Ruby, Go, Java or PHP, a refused Claude Admin API call for Enterprise Frontier Safeguards (EFS, in beta) customer-owned storage fails with an error whose text contains the whole response body. A developer can spot `error.details.error_code` there, with a value such as `organization_not_eligible`. Carrying that habit over to the Anthropic Rust SDK turns up nothing, as the body is absent from the error's text. The Rust route to the code is calling `error_code()` on the API error.